One matter sometimes needs a position that departs from a team's usual playbook while every other matter keeps the standard one. The commercial-legal plugin in anthropics/claude-for-legal records such departures inside the matter's own file, where they apply to that matter alone. Its examples are illustrations only: a LoL cap of 24 months instead of a house standard of 12, a relationship-preserving tone because the counterparty is a strategic partner, and English law in place of Delaware as governing law. The matter-workspace skill's `matter.md` template holds these under "Matter-specific overrides".